**Environment workers in Claude Managed Agents**

Environment workers belong to you rather than to Anthropic: each one is a process running on infrastructure you operate. In Claude Managed Agents (beta), an environment of type `self_hosted` functions as a work queue, and the environment worker is what serves it. Whenever you create a session that targets such an environment, Anthropic enqueues that session as a work item. A worker then claims the item, which is how the session's tool execution ends up on your host.